**Resuming Remote Control and telling sessions apart in Claude Code**

To pick up the latest Remote Control session again, run `claude remote-control --continue`, a usage that Claude Code documented in version 2.1.229 on August 12, 2026. Session listings became easier to read in that version too. A Remote Control session that has disconnected shows as `offline`, and a cloud session shows as `cloud`; both labels come from `ListAgents`.